**Q: Our company is about to expand into a new country. Which Claude for Legal plugin would I even look in for that?**

The employment-legal plugin has it. Its international-expansion skill backs two commands. `/employment-legal:expansion-kickoff` starts expansion planning for a new country, so that is the one to run at the outset. Once the project is under way, `/employment-legal:expansion-update` updates the status of the in-progress expansion project. Anthropic's Claude for Legal repository also suggests running a plugin's cold-start interview again when your practice shifts materially, and it names a new jurisdiction as one example. In this plugin that command is `/employment-legal:cold-start-interview`.